Before each planning meeting, Amara searches her repository by hand for leftover TODO comments and writes up what she finds. She would like a short TypeScript program to produce the summary.

The Claude Agent SDK fits. She imports `query` from `@anthropic-ai/claude-agent-sdk`, passes a prompt with options, and iterates over the messages:

```typescript
import { query } from "@anthropic-ai/claude-agent-sdk";

for await (const message of query({
  prompt: "Summarize the open TODOs in this repo",
  options: {
    model: "claude-sonnet-5",
    allowedTools: ["Read", "Glob", "Grep"],
    maxTurns: 8,
    cwd: "/path/to/repo",
  },
})) {
  if (message.type === "result" && message.subtype === "success" && !message.is_error) {
    console.log(message.result);
  }
}
```

The options choose `claude-sonnet-5`, pre-approve three tools (others stay available), cap the session at 8 turns and set the working directory. The `if` check prints only a successful, error-free result message. Amara points `cwd` at her own project, and the summary appears when the result message arrives.